The training lead at a dental chain wants to package her onboarding routine so Claude can reuse it, then pass it to the front-desk group. Her Claude Enterprise organization has the HIPAA configuration applied, which puts local Claude Code and Cowork sessions under its Business Associate Agreement (BAA) with Anthropic.

She needs to create and share a skill, and an Owner controls each step in the "Policy" tab of **Organization settings > Plugins & skills**. Creating skills in Claude and Cowork requires both **Skills** and **User-created skills** to be on. Sharing with one member or the whole organization requires skill sharing to be turned on, and sharing with a group requires **Share with groups**. The BAA covers none of these, so protected health information stays out. She can't demonstrate the routine on screen either: Record a skill in Cowork, where Claude watches the screen, is not available.